**What a missed prediction is good for**

Both configurations of a Claude-based subtitle translator scored a little under the ranges that its developer had forecast. He reads the miss as proof that forecasting is pointless and considers removing that step from his tuning loop.

The miss is the useful part. In a Claude cost search, predicting before measuring turns each round into a correction of the optimizer's own predictions. One measured search went the same way: both round-2 cells (the configurations under test) landed just below the predicted intervals. The optimizer said so and re-centered. For round 3 it registered a falsifier, a stated outcome that would mean the lever is dead, and that falsifier is what cleanly caught that the prompt lever produced no win.

The developer keeps the step, records the miss, and shifts and widens his next intervals.